**Runbook: before editing an agent or client after a finished workflow run**

Use this when a dynamic workflow run in Claude Managed Agents (beta) has already happened and the goal is better quality, lower cost or more speed. A dynamic workflow is one that the agent writes itself, and a run executes it in phases across threads.

1. **Distrust a diagnosis made from timings.** Event timings record when each phase and thread ran. They say nothing of what the workflow made them wait for. The workflow should be read before changing the agent or the client code, even if the timeline seems to point at a cause.
2. **Collect the evidence that takes no paid turn.** Read the phases in `workflow_run.created`, the first input of every thread, and the `system` of each agent the workflow defined. These show how the work was divided and what each thread was told at the start.
3. **Confirm that the work is over.** If a run is still open, wait for it to end, unless it is paused, its state is unclear, or it could run for hours.
4. **Get approval, then ask the agent to print the workflow.** This is the only way to read it, and it is a paid turn in the session. Hold all edits until the session's owner has answered.
5. **Fall back when the workflow is out of reach.** That happens when no run exists yet, a run is still open, the session is archived, the agent no longer has the workflow, or the printed phase names disagree with `workflow_run.created`. Work from the run's events and threads, and label the change as an inference from them.

One shortcut applies: when the exact edit has been specified (the line to add, the setting to change), make it and note that the workflow was not read.